**Q: My understanding is that /create-viz only works if a data warehouse is hooked up. Is that right?**

A: No. The create-viz skill in Anthropic's Data Analyst plugin covers three ways of getting data, and only one involves a warehouse. If a data warehouse is connected and the data needs querying, the skill tells Claude to write and execute the query and load the results into a pandas DataFrame, the table structure of Python's pandas library. If you paste or upload data, Claude is told to parse it into a DataFrame and clean it as needed, with type conversions and null handling. If the data comes from a previous analysis in the same conversation, the instruction is to reference that existing data.